Zero data retention, abbreviated ZDR, has a single point of overlap with Claude's beta product for running agents in sessions. The exception needs two conditions together: the setup is self-hosted, with sandboxes on your own infrastructure, and it falls under Legacy ZDR. Every other use of Claude Managed Agents is ineligible for ZDR, and sessions that run in cloud sandboxes belong to that ineligible group.